A CTO has a few minutes before her next meeting and wants to see an agent actually respond on her laptop before committing her leadership team to a training session.

The Claude Agent SDK workshop (the anthropics/agent-sdk-workshop repository, built on the Python SDK) is designed to take under 2 minutes from start to first output. She clones the repository and runs `pip install`. Next she copies the example environment file:

```
cp .env.example .env
```

She pastes her API key into the new `.env` file, taking care not to edit `.env.example` by mistake. Then she launches the guided demo:

```
./workshop demo
```

No other accounts are involved, since the workshop's tools use local mock data and the only network dependency is the Claude API. If output fails to appear, `./workshop check` looks for setup problems.